A payments company has overlapping name patterns, and Themba Zulu needs to predict where Claude's sessions in `inc-pay-42` will run. Three Claude Tag channel rules match it, each choosing a different self-hosted environment:

- `inc-pay-4*`, for all workspaces
- `inc-*`, on the channel's workspace
- `inc-pay-*`, on the channel's workspace

Claude settles this in two steps. Scope comes first: a rule on the channel's own workspace is used ahead of a rule for all workspaces, which eliminates `inc-pay-4*` despite its longer pattern. Between rules in the same scope, Claude picks the pattern with the most characters that aren't wildcards. `inc-pay-*` has eight and `inc-*` has four, so new sessions use the environment on `inc-pay-*`.

This assumes the channel has no **Environment** setting of its own, since that would take priority over every rule.